# Message Batches API versus synchronous Messages calls

The Message Batches API takes many Claude Messages requests together and works through them asynchronously, so the answers are collected later instead of arriving call by call. Compared with sending synchronous Messages calls one after another, it costs 50 percent less and gives higher throughput. Most batches are done in less than 1 hour. It is the right pick when the volume of requests is large and the developer can wait, and it is a poor match for a task that requires an immediate response.